Cloudflare Workers is a hosting option for a Claude Managed Agents MCP server, in addition to the platforms its `Dockerfile` targets. The move requires using `env` where the code has `process.env`, and exporting a fetch handler where it has `Bun.serve`:

```ts
export default { fetch }
```

The port is possible because the server's transport, `WebStandardStreamableHTTPServerTransport`, is fetch-native. The server in question is the TypeScript MCP quickstart `mcp-server-typescript` from Anthropic's claude-quickstarts repository.